`bin` in a Node/TypeScript MCP server project should point at `dist/index.js`, according to the quality checklist in the mcp-builder skill's SDK v2 guide. The entry file `src/index.ts` should begin with this line:

```typescript
#!/usr/bin/env node
```

The checklist closes with two verification items. `npm run build` must complete without errors, and the self-check script, which starts the built server, calls its tools as a client would and exits non-zero on any failure, must pass against the built server.